**Analyzing a TRES Finance report locally**

When a user wants answers from a TRES Finance report rather than only the file, Claude fetches the presigned URL and reads it into a pandas frame:

```python
resp = requests.get("<presigned_url>")
resp.raise_for_status()
df = pd.read_csv(BytesIO(resp.content))
```

Inspection always begins with `df.head()` and `df.dtypes`. Tools such as `pivot_table`, `describe`, `value_counts` and `groupby` then answer the question, amounts appear as `f"${value:,.2f}"`, and big frames get a summary instead of a full dump. The `tres-report-analyzer` skill covers deeper per-report analysis. This optional procedure is Step 3 of `tres-report-create` in the TRES Finance plugin for Claude Code.